**Who can open the Claude Tag Activity page**

The Activity page, the audit view for Claude Tag in admin settings, opens only for Owners of the Claude organization. That limit does not extend to Claude Tag's other audit trails, such as the attribution on an action or a connected service's audit log. Each of those is visible to anyone who has access to the underlying surface, meaning the place where the record lives.